**`Run`, handler functions and lambdas in the Claude tool runner**

`Run` is the delegate on a C# `BetaRunnableTool` that executes when Claude calls the tool. Go fills the same role with a handler function passed to `toolrunner.NewBetaToolFromJSONSchema`, and Java with a lambda on its own `BetaRunnableTool`. All three belong to the tool runner, a beta helper in the Claude SDKs that carries out Claude's tool calls and manages the conversation. In each language the executable piece is supplied together with the tool's definition, so one object both describes the tool and performs it.